**Does Zoom's web SDK have more than one way of handling video? I keep seeing WebRTC and WebAssembly mentioned.**

Yes. The HD video resolution guide in the partner-built Zoom plugin for Claude (in the anthropics/knowledge-work-plugins repository) describes two modes. WebRTC is the primary mode in SDK v2 and later, and the guide credits it with enhanced performance, adaptive bitrate and better congestion control. WebAssembly is the fallback. It runs a custom Zoom codec, delivers more reliable 720p, and supports virtual backgrounds. In the guide's comparison, WebRTC's listed strengths concern performance and adapting to the network, while the WebAssembly fallback's concern steadier 720p and backgrounds.